To continue to the next page of Workspace members, a client of the Claude API's beta List Workspace Members endpoint sets the `after_id` query parameter to the final ID on the page it just received. There is no need to dig that ID out of the `data` array, since the response states it in a field of its own, `last_id`, typed as either a string or null.